# Decision Guide: Where the VC++ Runtime Goes in a Zoom Meeting SDK Windows App

According to the Windows deployment guide in the Zoom plugin for Claude (a partner-built plugin in Anthropic's `knowledge-work-plugins` repository), an app built on the Zoom Meeting SDK must ship with the appropriate Microsoft Visual C++ (VC++) runtime libraries. Begin by identifying the target architecture, since it determines which DLLs to copy, where to put them, and what happens to the SDK's `bin/aomhost` directory.

**Is the build x64?** This is the most common case. Remove the `bin/aomhost` directory first. Then place the x64 runtime DLLs in the same directory as the SDK DLLs.

**Is the build x86 (32-bit)?** Keep `bin/aomhost`. The x86 runtime DLLs have two destinations and must be copied to both `bin` and `bin/aomhost`. Of the three architectures, only this one retains the directory.

**Is the build ARM64?** Remove `bin/aomhost`, as with x64, and then copy these eight DLLs:

```
msvcp140.dll
msvcp140_1.dll
msvcp140_2.dll
msvcp140_atomic_wait.dll
msvcp140_codecvt_ids.dll
vccorlib140.dll
vcruntime140.dll
concrt140.dll
```

The handling of `bin/aomhost` can be summarized as follows:

| Architecture | What to do with `bin/aomhost` |
|---|---|
| x64 (most common) | Remove it before copying the runtime DLLs |
| x86 (32-bit) | Keep it, and copy the runtime DLLs into it as well as into `bin` |
| ARM64 | Remove it before copying the runtime DLLs |

A packaging process that serves several architectures therefore needs at least one branch: x64 and ARM64 delete the directory, while x86 fills it. Each architecture also has its own DLL list, so the lists are not identical.